**Same analysis, two different bills**

Two Claude API requests ask for the same sandboxed calculation, yet only one of them incurs a charge for running code. The first offers the code execution tool alone, so its execution time is billed. The second also carries a web tool, and its cost is limited to ordinary input and output tokens. The versions that qualify a request for free code execution are `web_search_20260209` and `web_fetch_20260209`, plus anything later. One of the two is enough, and it has to be in that request.